A research assistant is wrapping up a project and wants to retire the database key she gave Claude for a Claude Science plugin. Her colleague, meanwhile, has been issued a new key and needs to swap out his old one.

Both tasks happen in the same place: **Settings > Capabilities > Credentials**, where an API key saved for a plugin's site can be replaced or removed. Removing it there takes the key out of Claude, but it doesn't cancel the key. A removed key stays valid at the site until it is revoked at the site itself. To shut off the credential completely, the assistant removes it from **Credentials** and then revokes it at the site that issued it.